**Q: First time doing this. What background do I have to hand Claude before it can make a program design toolkit for us?**

Give Claude information on your Theory of Change model, which is your account of how the program's work leads to its intended results. You can instead share documentation that covers your inputs, outputs, immediate outcomes and goals. One or the other is the required context for a program design toolkit, the multi-sheet Excel workbook Claude builds for planning a program.

A simple way to express the causal chain is this pattern:

"If we do X → then Y happens → leading to Z impact"

For a job training program, that might read: if we provide career coaching and interview training → then participants land entry-level IT jobs → leading to economic mobility.